**Q: Does Anthropic have any training aimed at researchers? I don't have much time, and I'd like something I can put on my CV afterwards.**

Claude Academy has a course called AI Fluency for Scientists, which is currently in beta. It is a structured program that teaches you how to approach your scientific work in an AI-fluent way. The time commitment is about 3 hours, spread over 40 lessons of 2 to 7 minutes each, so it fits into short gaps in a day.

On the CV point, the course gives no completion badge. What you come away with is what you build during it: a workspace where Claude knows your research, an agent that reports on new papers weekly, and a five-task benchmark for testing new models.